Bench, computational and clinical researchers in the life sciences who have never used AI can learn by doing short exercises directly in Claude. Lessons of 2 to 7 minutes each, most of them hands-on, make up the Claude Academy course built for this audience: AI Fluency for Scientists (beta), which lists no AI experience as a requirement.